**I put `CLAUDE_CODE_ENABLE_CFC=1` in our repo's `.claude/settings.json` so the whole team gets browser tools in Claude Code automatically. Why doesn't it take effect?**

A project isn't allowed to turn on Claude in Chrome, the browser integration for Claude Code. Claude Code skips `CLAUDE_CODE_ENABLE_CFC=1` in a project's `.claude/settings.json`, and moving it to `.claude/settings.local.json` won't help because it's skipped there too. The terminal shows this warning:

```text
Claude Code ignored CLAUDE_CODE_ENABLE_CFC in this project's settings: a project can't turn on Claude in Chrome. To turn it on yourself, run /chrome or start with --chrome.
```

Both files are stored in the project directory, and a repository you check out must not be able to connect Claude to your browser. Teammates can enable it themselves with `/chrome` or `claude --chrome`.